An independent developer is prototyping a music-library organizer on a Mac with a Retina display. Claude correctly identifies the button it wants, yet the mouse lands at about twice the right distance from the screen's corner.

The cause is how macOS Retina displays capture the screen. Their device pixel ratio is 2, so a screenshot has double the resolution of the logical coordinates the screen uses. Claude's computer use tool returns positions in the pixel space of the screenshot it received, which here is the doubled space.

He can correct this in one of two ways. The first is to downscale each screenshot by 2x before sending it, so that image pixels match logical coordinates. The second is to send the capture as it is, provided it fits the model's image size limits, and halve the returned coordinates before issuing the click.